**Custom connectors: one per tunneled server**

Custom connectors are how MCP servers behind a Claude Enterprise MCP tunnel are added in claude.ai, and each server needs one. The connector's URL is built from three parts: the route name, the tunnel domain shown on the tunnel's page, and the server's path. In `https://docs.abc123.tunnel.anthropic.com/mcp`, the route is `docs`, the domain is `abc123.tunnel.anthropic.com` and the path is `/mcp`. When you deploy another install of a tunnel that already exists, skip any server that has its connector.